A proxy route for the authorization server is the first step in sending backend OAuth calls through an MCP tunnel on Claude Platform (research preview). It goes under `routes`, next to the route for the MCP server:

```yaml
routes:
  mcp: http://your-mcp-server:8080
  auth: http://your-auth-server:8080
```

After any edit to `routes`, restart the proxy with `docker compose restart mcp-proxy`, or with `helm upgrade`.